Entry bundles in the Access Transparency transparency log (beta, Anthropic's Compliance API) contain every leaf, where a leaf is the log entry for one committed event. They let you read the complete set of committed events directly. An inclusion proof cannot do this: it shows that an event you were served is present in the log, and does not by itself prove that the Activity Feed listed every leaf.